A spreadsheet that Claude saves to a claude.ai project from its code-running environment falls in scope for review by the organization's AI security server, while a project document that Claude writes there doesn't. Project documents are in scope when a member saves them, or when Claude Code or Cowork writes them from a member's computer, signed in with that member's account. These rules belong to file checks, which Claude Enterprise organizations have in beta as part of Inference hooks.